A model auditor wants to flip a forecast between gloomy, expected and rosy outcomes by changing one number. The workbook he received repeats a long conditional formula in every projection cell, and tracing it is slow.

The dcf-model skill in Anthropic's anthropics/financial-services GitHub repository tells Claude to use a case selector cell, for example B6, holding 1=Bear, 2=Base or 3=Bull. A consolidation column then uses INDEX or OFFSET formulas to pull values from the correct scenario block, and the projection formulas reference that column. The recommended pattern is:

```
=INDEX(B10:D10, 1, $B$6)
```

The skill rejects IF statements scattered throughout the model, such as:

```
=IF($B$6=1,[Bear block cell],IF($B$6=2,[Base block cell],[Bull block cell]))
```

Its reason is that the consolidation column centralizes the logic and makes the model easier to audit. With that layout, the auditor changes B6 and checks the selection logic in one column.